**I'm new to this. Is there any setup on the cloud side before our Claude requests on Bedrock, Vertex AI or Foundry can be tagged per customer?**

Yes, a linking step comes first. Tagging uses user profiles: each end customer is registered once and gets a `uprof_` ID. Since these clouds can't create profiles, yours sit in a separate organization, and your cloud account must be linked to that organization before you send any ID. What you link depends on the platform:

- Amazon Bedrock: your AWS account.
- Vertex AI: your Google Cloud project.
- Microsoft Foundry: the organization that holds your Foundry resource, for deployments hosted on Anthropic only.

On Bedrock, only certain models and endpoints take the ID; elsewhere it can return a 400.